To get a title, company name, seniority and LinkedIn handle for someone missing from a Common Room workspace, Claude can read Prospector data without adding anything to that workspace. It filters on `fullName` `like` the person's name and `companyDomain` `eq` the company's domain, asking for `title`, `companyName`, `seniority` and `linkedInHandle`. Multiple matches prompt a question about which person is meant, and an empty result is reported along with an offer to search the web for the name and company. The Common Room plugin's contact-research skill runs this search against `ProspectorContact`.